Retiring a service often leaves behind a host rule that nobody needs. Taking it out of a Claude Tag Bundle requires the rule's `apr_` ID and the Bundle's `capp_` ID. Be careful first: dropping an allow entry or a block entry can give Claude more network reach than it had. With the Anthropic Python SDK and the Claude Tag API (beta, Claude Enterprise only), pass both IDs to `domains.delete`:

```python
client = anthropic.Anthropic()
entry_id = "apr_01Tk7mWb4XcQ9dF2yLs8Vn3e"
bundle_id = "capp_011CZkZjLP1cWxj5EtMmdgbq"

client.beta.organization.claude_tag.bundles.domains.delete(
    entry_id, bundle_id=bundle_id
)
```